**Reading capabilities as a tree**

The Claude Models API reports what a model can do in a field named `capabilities`, and that field is best pictured as a tree. Its branches include `image_input`, `structured_outputs`, `thinking`, `effort` and `context_management`. To learn whether a feature is available, follow the path for that feature to its end and read the `supported` flag found there.

Some paths are short: `structured_outputs.supported` is one step from the root. Two branches go deeper. Both `thinking` and `effort` have their own `supported` flag and also finer flags below it. Under `thinking.types` sit `enabled` and `adaptive`, and under `effort` sit `low`, `medium`, `high` and `max`.

A true flag on the branch does not vouch for every variant beneath it. The `thinking` entry for Claude Opus 4.8 (`claude-opus-4-8`) shows the difference:

```json
"thinking": {"supported": true, "types": {"enabled": {"supported": false}, "adaptive": {"supported": true}}}
```

Code that stopped at the first `true` would wrongly conclude that this model offers the `enabled` type.

The distinction matters most when an application chooses its model at runtime by filtering the list call. The condition should name the exact variant that the application needs. In the Python SDK, a condition for adaptive thinking with a large context window reads:

```python
def qualifies(m):
    return (m.capabilities and m.capabilities.thinking.types.adaptive.supported
            and (m.max_input_tokens or 0) >= 200_000)

candidates = [m.id for m in client.models.list() if qualifies(m)]
```

The leading `m.capabilities and` passes over models that have no capability data. The `or 0` keeps the size comparison from failing when `max_input_tokens` is empty.